Whether an app needs frame-level access decides how it should render Zoom Video SDK video on Windows, in the view of the partner-built Zoom plugin from Anthropic's knowledge-work-plugins repository. Only when frames are required for AI, effects or custom recording does its Windows Video SDK guide point to the self-rendered Raw Data Pipe. For standard video display, the guide's summary advice is to let the SDK draw through the Canvas API.